Each department of a city government keeps adding functions to the residents' chatbot: parking permits, waste pickup, park bookings, business licenses. The count is nearing 1,200, and the developer still loads all of them into Claude's context for every question.

A library of hundreds or thousands of tools is what the tool search tool on Claude Platform is built for. Loading all definitions up front causes two problems as the library grows. One is context bloat, where definitions consume tokens before any work begins. The other is worse tool selection accuracy, which declines beyond 30–50 available tools.

The developer adds `tool_search_tool_regex_20251119` or `tool_search_tool_bm25_20251119` to the `tools` list, keeps sending every definition, and sets `defer_loading: true` on those that can wait. On a supported model such as `claude-sonnet-5-6`, Claude then searches the catalog and loads only what the resident's question needs. Both variants are available on Claude 4.5 and later models.